**Moving the vulnerability detection agent off canary.c**

*Q: Cookbook vuln agent works on canary.c. How do I aim it at my own repo?*

A: Change the working directory. `canary.c` is just the small sample file with planted bugs that ships with the Claude Cookbook's vulnerability detection agent tutorial (April 22, 2026). In the Python Claude Agent SDK, the `cwd` option of `ClaudeAgentOptions` sets the target directory the agent's file tools explore, so point it at a real checkout:

```python
from claude_agent_sdk import ClaudeAgentOptions

options = ClaudeAgentOptions(
    model="claude-opus-4-7",
    cwd="/path/to/your/checkout",
    allowed_tools=["Read", "Grep", "Glob"],
    disallowed_tools=["Bash"],
)
```

Before running it, make sure you are authorized to assess that code, which is required for any real target. The tutorial's system prompt tells the agent that the code owner authorized the work, the sandbox is isolated and read-only, and findings go to responsible disclosure. Keep all three claims true.